**Keeping finished eval cases after a crash**

An eval run on a Claude-powered app can take minutes to hours, and a runner that saves only at the end loses everything if it fails midway. The hill-climbing workflow (`/claude-api hillclimb`, a loop of changing the app and rerunning a fixed eval) avoids this by appending output the moment each case finishes. Every combination of case and repetition gets its own line of JSON, so two reps of a case produce two lines. The file that collects them is `results.jsonl`.